**Q: I push Claude Desktop settings through MDM, but a colleague uses a JSON file and his key names don't match mine. Is one of us wrong?**

Probably neither. Claude Desktop's managed configuration keys come in two forms. The MDM key name is for plist or registry deployment, and the equivalent JSON shape is for a local file or bootstrap remote configuration. The names can differ between the two. The MDM key `inferenceTokenWindowPeriod`, for example, is written like this in JSON:

```json
{
  "tokenLimits": {
    "windowPeriod": "monthly"
  }
}
```

The Claude Desktop configuration changelog shows both forms, with keys grouped by the release in which they first shipped. That tells you how a key is spelled for your deployment method and which version introduced it. This one arrived in v20.24353.0 (2027-01-05).